`rate_limit_error` (HTTP 429) on the Claude API covers three distinct situations. The first is exceeding a per-minute limit on requests, input tokens or output tokens. The second is reaching the monthly spend cap of the usage tier, where retries fail until access resumes. The third applies to Claude Opus 5.6 and Claude Sonnet 5.6: the organization has used up its share of time for compiling JSON output schemas. On Amazon Bedrock and Vertex AI, that third situation is reported as a 529.